A bookshop's backend already has a function that checks stock by title, and the team wants Claude to be able to use it. Two jobs fall to the team on the Claude Messages API. First, the request must describe the function's arguments. Second, the team's application must execute the function after Claude asks for it in a `tool_use` block. The argument description is the tool's `input_schema`, shown here with the Anthropic Python SDK:

```python
client = anthropic.Anthropic()
response = client.messages.create(
    model="claude-opus-5-6",
    max_tokens=1024,
    tools=[
        {
            "name": "check_stock",
            "description": "Check how many copies of a book are in stock.",
            "input_schema": {
                "type": "object",
                "properties": {"title": {"type": "string", "description": "Book title"}},
                "required": ["title"],
            },
        }
    ],
    messages=[{"role": "user", "content": "Is Moby-Dick in stock?"}],
)
```